**Q: I tapped through the permission prompts too quickly in Claude for iOS and now want to pull back its access. Am I stuck with what I chose?**

You can change these permissions at any time in your device settings. Go to **Settings > Claude**, where you'll see all available permissions, such as Location, Calendar, and Reminders. Tap a permission to adjust its access level. Toggling between "While Using App" and "Ask next time" changes Claude's access, and choosing "Never" removes the permission. Apple Health permissions, which apply to the US-only beta health features on Pro, Max, and Ultra plans, are managed in a different place: **Settings > Health > Data Access & Devices > Claude**.